**Q: If I call DELETE on a shared space's admins path in Zoom Team Chat, the person just drops back to being a regular member. Have I got that right?**

Yes. The Team Chat reference in the partner-built Zoom plugin for Claude summarizes that Zoom Team Chat API operation as "Demote shared space administrators to members", with the operation ID `demoteSpaceAdmins`. The reverse step uses the same path with `POST`, which promotes shared space members to administrators under the operation ID `promoteSpaceMembers`.

```
POST   /chat/spaces/{spaceId}/admins
DELETE /chat/spaces/{spaceId}/admins
```

Removing members from a shared space is a separate operation, `DELETE /chat/spaces/{spaceId}/members` (`deleteSpaceMembers`).